**`request_id` on `claude_code.tool_result`**

On Claude Code v2.1.310 or later, the OpenTelemetry event `claude_code.tool_result`, which records a completed tool execution, has a `request_id` attribute. Its value is the request ID of the API response that contained the tool call, or that contained the Code Mode code that made the call. Use it to join the tool call to the API events of that response. The attribute is absent in two cases: the response had no request ID, or no API response contained the call or its code.